# How to build the freshness banner for a Claude for Manufacturing page

The freshness banner is a "Sources" table that opens any page built on export-sourced data. The Claude for Manufacturing style guide, `shared/artifact-style.md`, names it the one component that is not optional, following `absent-is-not-zero.md`.

1. Place the banner before any numbers on the page.
2. Create four columns: Source, Last refreshed, Covers and Status. Together they state each source, when it last refreshed and what window it covers.
3. Follow the guide's table rules: hairline row dividers with no heavy grid, numbers and identifiers right-aligned in `--font-mono`, and a `.table-scroll` wrapper.
4. Put stale or missing sources first and give them a `--critical` or `--warn` pill.
5. Keep a row with a status for any source that could not be read. The banner is never rendered empty.

```html
<div class="panel freshness">
  <h2>Sources</h2>
  <div class="table-scroll">
    <table>
      <thead><tr><th>Source</th><th>Last refreshed</th><th>Covers</th><th>Status</th></tr></thead>
      <tbody>
        <tr>
          <td>Inspection export</td>
          <td class="num">Aug 14</td>
          <td class="num">Aug 1–14</td>
          <td><span class="status status--critical">19 days stale</span></td>
        </tr>
        <tr>
          <td>NetSuite</td>
          <td class="num">Sep 8 06:10</td>
          <td class="num">Aug 1 – Sep 8</td>
          <td><span class="status status--good">Live</span></td>
        </tr>
      </tbody>
    </table>
  </div>
</div>
```

In this example from the guide, the stale inspection export sits above the live NetSuite row. The marks in the Status column are status pills: small rectangular stamps with a 2px radius and uppercase, weight-600 `--text-xs` text, letter-spaced at 0.04em. Pills take semantic colours only and never the accent. Each of the classes `status--good`, `status--warn` and `status--critical` uses its soft token as the background and its strong token for the text, so the stale row above shows `--critical` text on `--critical-soft`.